**Two questions a new teammate keeps asking**

Sam joined an analytics team last week and is learning Claude Code. Partway through a session he wants to know what material Claude is currently carrying and which model is answering him. So far he has been scrolling back through the history and guessing.

Each question has its own command. To inspect what is currently loaded into context, the text sent to the model with his prompts, he runs:

```text
/context
```

To see which model he is using, check which models his account can use and switch between them, he runs:

```text
/model
```

He can run `/model` at any time, and switching mid-session keeps the conversation intact. His default model depends on how he signed in and on his organization's settings. Names, versions and availability change over time, so `/model` is the reliable answer for his account.